`Claude login not accepted · Run /login, then try again` is the Claude Code error for a cloud session that the server refused to create. The server answered with a 401 because it didn't accept the Claude login this machine sent, usually because the login expired or was revoked. When the server gives its own reason, that reason forms the first part of the line instead. To recover, run `/login`, complete the sign-in, and start the session again.